A code-review bot comments on pull requests using Claude Opus 4.6. Its maintainer has a branch that drops the fixed reasoning allowance, one hand-tried example looks fine, and he is tempted to ship it to all repositories tonight.

A measured comparison should come first. The branch moves Claude API requests from extended thinking, where `budget_tokens` sets the depth and Claude thinks at the start of each assistant turn, to adaptive thinking, where `output_config.effort` sets the depth and Claude thinks when the request calls for it. Before moving traffic, he runs a sample of real requests, such as past pull requests, under the new settings and compares three things with the earlier results:

- answer quality
- latency
- `usage.output_tokens_details.thinking_tokens`, the thinking token count in the response's usage data

During the same run he watches for a `stop_reason` of `max_tokens`, which calls for a higher `max_tokens` or a lower effort level.